`~/.claude/data/healthcare/fraud-detection/` is the directory where the fraud-detection skill in Anthropic's anthropics/healthcare repository keeps its data. The contents are populated at runtime and never committed. They include `data-cache/reference/<quarter>/reference.duckdb` (about 37M rows, about 2GB), the policy text files `policy/*.txt`, and `data-cache/corpus.duckdb`, which is loaded via `LOAD-CLAIMS.md`. Setting `$CLAUDE_HEALTHCARE_DATA` overrides the parent directory. Nothing should be written to the plugin install path, which is a versioned cache wiped on upgrade.